The Harvest plugin for Claude includes four time-tracking tools in the tool list on its marketplace listing: `get_running_timer`, `get_time_report`, `list_time_entries` and `delete_time_entry`. Their names refer to the running timer, time reports and time entries. Like the rest of the plugin, they operate as the signed-in person, so they only see or change what that person's Harvest role and permissions allow.